Diego gave his Claude agent a way to save notes, sent one request, and received a request to view a directory instead of an answer. His script printed it and exited.

The Claude memory tool (`memory_20250818`) is client-side, so the application needs a loop. It calls the API, executes every content block whose `type` is `"tool_use"`, appends the results as a `"user"` message, and calls again. The loop stops when a response contains no tool uses. In this Python sketch, `run_tool` is Diego's own function that executes a call and returns its tool result:

```python
while True:
    response = client.beta.messages.create(
        model="claude-sonnet-4-6",
        messages=messages,
        tools=[{"type": "memory_20250818", "name": "memory"}],
        betas=["context-management-2025-06-27"],
        max_tokens=2048,
    )
    messages.append({"role": "assistant", "content": response.content})
    tool_results = []
    for content in response.content:
        if content.type == "tool_use":
            tool_results.append(run_tool(content))
    if tool_results:
        messages.append({"role": "user", "content": tool_results})
    else:
        break
```

The May 22, 2025 Claude Cookbook tutorial for Claude Sonnet 4.6 described memory as beta.